**What `guardrail.trace` omits**

The `guardrail.trace` event in the Claude apps gateway's audit log reports which Amazon Bedrock guardrail filters fired, but it leaves out the text a filter matched. That exclusion covers the `match` field of Bedrock's trace. Developers don't get Bedrock's trace data either, because the gateway removes it from each reply, whether the reply is streamed or not. The event is turned on with `guardrail_trace: true` on a Bedrock upstream and requires Claude Code v2.1.314 or later on the gateway server.